Suppose a Go service sends the same long system prompt to the Claude API on each request and wants it cached for the standard time to live, which is 5 minutes. No TTL value has to be written for this case. The developer wraps the prompt in an `anthropic.TextBlockParam`, puts that block in `System`, and fills its `CacheControl` field from the Go SDK helper `anthropic.NewCacheControlEphemeralParam()`.

```go
System: []anthropic.TextBlockParam{{Text: longSystemPrompt, CacheControl: anthropic.NewCacheControlEphemeralParam()}},
```